# Questions and answers on hook types in the TypeScript Agent SDK

**What type does a hook return?**
The return value is typed `HookJSONOutput`. It is a union with two members, one asynchronous and one synchronous:

```typescript
type HookJSONOutput = AsyncHookJSONOutput | SyncHookJSONOutput;
```

**Which values can a `Setup` hook see in `trigger`?**
Only two. `SetupHookInput`, whose `hook_event_name` is `"Setup"`, restricts `trigger` to `"init"` or `"maintenance"`. The values `"manual"` and `"auto"` belong to the `trigger` field of the `PreCompact` and `PostCompact` inputs.

**What does a `PermissionRequest` hook learn about the tool?**
`PermissionRequestHookInput` always gives the tool's name as the string `tool_name` and its input as `tool_input`, typed `unknown`. Two further fields may be absent: `permission_suggestions`, an array of `PermissionUpdate`, and `mcp_server`, a `McpServerProvenance`.

**How can a hook tell why an instructions file was loaded?**
It reads `load_reason` on `InstructionsLoadedHookInput`. The five possible values are `"session_start"`, `"nested_traversal"`, `"path_glob_match"`, `"include"` and `"compact"`.

**Is `memory_type` the same thing as `load_reason`?**
No, they are separate required fields of the `"InstructionsLoaded"` input, alongside `file_path`. `memory_type` takes `"User"`, `"Project"`, `"Local"` or `"Managed"`.

**Which `InstructionsLoaded` fields need a presence check?**
Three of them do: `globs`, which is an array of strings, and the strings `trigger_file_path` and `parent_file_path`.

```typescript
function onInstructions(input: InstructionsLoadedHookInput): HookJSONOutput {
  console.log(input.memory_type, input.load_reason, input.file_path, input.globs ?? []);
  return { continue: true };
}
```

The returned object matches `SyncHookJSONOutput`, where `continue` is an optional boolean.